Every time a new moving job comes in, a removals firm rewrites its assistant's standing instructions to include that customer's furniture list and van size, then saves the assistant again.

Claude Managed Agents (beta) keeps those two kinds of text apart. The agent's `system` field holds the system prompt, which defines behavior and persona. User messages are distinct from it and should describe the work to be done. The lasting part goes in the agent, shown here with the Python SDK's `client`:

```python
agent = client.beta.agents.create(
    name="Load Planner",
    model="claude-opus-5-6",
    system="You are a practical load planner who answers in numbered steps.",
)
```

A request such as "Plan the loading order for a sofa, two wardrobes and thirty boxes" is then sent as a user message in a session, and the same agent serves every job.